The onboarding wizard of a fitness-studio booking app throws errors that nobody can reproduce by hand. A TypeScript developer wants Claude to step through the wizard already open in the browser, read console output along the way, and never load a different URL. She isn't sure where such switches go in the constructor.

They go in the options object, under `configs`. Anthropic's TypeScript SDK has a browser toolset in beta, whose individual actions are called members, and each can be enabled or disabled:

```typescript
const browser = new MyBrowser(backend, {
  configs: { read_console: { enabled: true }, navigate: { enabled: false } }
});
```

Here `MyBrowser` is her driver, a subclass of `BetaAbstractBrowserToolset20260801` that implements `read_console`. She lists just the members she is changing. Should Claude call `navigate`, the SDK refuses that call before her code runs.